Years of shoots have left a wedding photographer with messy folders and repeated copies of the same files. He has never typed a command into a terminal, and he asks a friend whether anyone without programming skills has ever used a coding tool for cleanup like this.

According to Anthropic, many people did. In "How people are using Claude Cowork," the company said that when it released Claude Code in 2025, it was surprised at how many non-technical users started playing around with it. People who had never opened the terminal before used Claude Code to create agents that organized folders, deduplicated files (removed the repeated copies) and wrote spreadsheet formulas. Anthropic added that the terminal stayed slightly intimidating for other people, and it built Claude Cowork to bring the same agentic capabilities into the chat interface.